**Q: Last time I priced Claude Opus it was $15 in and $75 out per million tokens. Still that expensive?**

No. That rate belongs to Claude Opus 4.1 and Claude Opus 4, both now retired except on certain cloud platforms. Later Opus versions cost much less. Base prices per MTok (million tokens) fall into three tiers:

| Models | Input | Output |
| :-- | :-- | :-- |
| Claude Opus 5.6, 5.5 | $4 | $20 |
| Claude Opus 5, 4.8, 4.7, 4.6, 4.5 | $5 | $25 |
| Claude Opus 4.1, 4 | $15 | $75 |

As an example, one million input tokens plus one million output tokens comes to $24 at base price on Claude Opus 5.6, compared with $90 on Claude Opus 4.1.